**Q: `$.env.set` throws in my Claude Code mod. Fix?**

Check the text of the error. If it contains `is not for plugins outside policy to change`, the throw comes from Claude Code's built-in guard, which can refuse individual calls that a mod makes. Your mod tried to change an environment variable that the guard refuses.

The fix is to remove that `$.env.set` call. If the mod sets several variables, look for the call that raises this error and delete that one. The message reaches you as the error that `$.env.set` itself throws, so the text of that thrown error is where you confirm the guard is the cause.